No update can turn a `bearer` credential into an `oauth2_jwt_bearer` one in the beta Claude Tag API for Claude Enterprise organizations. The route is `DELETE /credentials/{credential_id}` for the old credential, followed by `POST /credentials` for its replacement, both under the Bundle's URL. The reason is an immutable value that must nonetheless be repeated whenever an update sends authentication settings: the `type` in the credential's `auth` object.